After moving his team's request-checking service to new hosting, a backend engineer named Sam suspects that some Claude requests went ahead with no check at all. The service is the organization's Inference hooks endpoint, and the organization is set to fail open, meaning a request proceeds when no verdict can be obtained. The Compliance API activity feed in the Claude API lists those cases:

```
GET /v1/compliance/activities?activity_types[]=inference_hooks_request_failed_open
```

An `inference_hooks_request_failed_open` activity records a request that proceeded without inspection under that configuration. Its `reason` explains why no verdict came back and is one of `"endpoint_error"`, `"endpoint_timeout"`, `"internal_error"` or `"unspecified"`. Sam tallies the entries by `reason` to separate timeouts from errors. These per-request activities are not recorded while the Inference hooks circuit breaker is tripped, so the tally omits such periods.